A data-pipeline engineer at a retailer maintains one client library for the Claude API. To guess how a list is paged, it applies a shortcut: if the response contains `has_more`, switch to `after_id`. On one endpoint the guess is wrong, because the response contains `next_page` too.

The presence of `has_more` doesn't identify the scheme. Message Batches, Models and several Admin API endpoints take `after_id`/`before_id` and return `has_more`/`first_id`/`last_id`. Most Claude Managed Agents (beta) list endpoints instead take a `page` cursor, an opaque value from an earlier response, and return `next_page`. Some endpoints on that `page` scheme also return a `has_more` boolean alongside `next_page`.

Exact pagination fields vary by endpoint, so she drops the shortcut and configures the scheme per endpoint from its reference page. For an endpoint on the `page` scheme, the library sends the `next_page` value as `page`.